Anthropic's "Claude for Security Leaders, Level 2" workshop continues from Level 1, where attendees took one flaw from scan to a draft fix. Level 2 hands Claude a bigger project with four parts. Attendees put a threat model to work, burn down a realistic scanner backlog, fix findings with tests and pull requests, and hunt down every other place the same flaw lives.